In a camera-gear comparison chat, shoppers see an answer that opens with "Of those three lenses..." although no lenses were named. The backend continued an interrupted web lookup and displayed only what the final call returned.

When a Claude Messages API turn that uses server tools stops with `stop_reason` `pause_turn` and is then continued, the last response holds only the final part of the turn. The earlier parts are in the paused responses. Keep those as well, both to show the whole turn and to continue the conversation. In Python, collect each response as it arrives:

```python
turn_responses.append(response)
if response.stop_reason == "pause_turn":
    messages.append({"role": "assistant", "content": response.content})
```

The chat can then render `turn_responses` in order. A helper that returns just its last response and throws away its local `messages` list loses the earlier portion.